An unusable key has a cost beyond encryption on Claude Platform. While the Default Workspace's key is out of Anthropic's reach, events are lost for the endpoints that rely on it. This warning concerns organization webhooks (beta), which otherwise continue to be offered on the Claude API to organizations that use customer-managed encryption keys (CMEK).